**Claude's enterprise capabilities as described in July 2024**

Claude's enterprise capabilities included four items in a reference answer from the evaluation set of the Claude Cookbook's Retrieval Augmented Generation guide, published July 2, 2024, for older models (its recorded run used Claude 3 Haiku and Claude 3.5 Sonnet). Claude had a 200K token context window. It supported tool use for integrating with specialized applications, and it accepted multimodal input. It also offered enterprise-grade security and data handling for sensitive information.